**Who measures our usage, Google or Anthropic, and in what unit?**

*Running Claude Models on Google Cloud (Anthropic managed). I want to check the numbers myself.*

Anthropic does the metering. It reports your usage to Google Cloud in Claude Consumption Units, and one unit equals $0.01 USD. At that rate, 25,000 units come to $250.

You have two ways to look at the underlying data. In the Claude Console, open the **Usage** and **Cost** pages. From code, query the Usage and Cost Analytics API, which is in beta. Of the three predefined IAM roles for this offering, only `roles/claude.admin` allows the usage and cost API calls, so check the caller's role first.